AI leaders sit inside Investments and Global Distribution at T. Rowe Price, while the job of evaluating and scaling AI firm-wide falls to its innovation hub, T. Rowe Price Labs. Both arrangements frame how the investment firm uses Claude for research, multi-step processes and tool building. They come from the AI leadership model that T. Rowe Price announced in August, before the September 10, 2026 news of its Claude expansion.